# Turning async tools on or off in a Claude Managed Agents session

Claude Managed Agents is in beta and uses the beta header `managed-agents-2026-04-01`. Whether a session gets async tools is decided by a field in the request that creates the session. The spelling of the field depends on where you write it:

| Where | Field name |
| --- | --- |
| API request body | `async_tools` |
| Java SDK, PHP SDK | `asyncTools` |
| C# SDK, Go SDK | `AsyncTools` |

There are two valid ways to create a session with no async tools. You can leave the field out of the request, or you can send it with the disabled type:

```json
{"async_tools": {"type": "disabled"}}
```

In both cases, the response reports the setting as `{"type": "disabled"}`. A third approach that looks natural, sending `"async_tools": null`, isn't accepted, and the API answers it with status 400.

Asking for async tools can fail at creation too. Such a failure has status 400 and the error code `async_tools_unsupported`, and it comes in two variants that you tell apart by reading the message. One message contains `does not support async tools`, and the other contains `is not available for this session`.

The first variant concerns a model. The message names a model that lacks support for async tools, so you either switch to a model that has support or drop the field. Dropping it means removing `async_tools` from the request body, or leaving `asyncTools` (Java, PHP) or `AsyncTools` (C#, Go) unset in SDK code. The second variant concerns what Anthropic offers to you or for the session's configuration, and it's resolved by omitting the field or contacting support.